# Troubleshooting: macOS tools that fail inside the Claude Code sandbox

## `gh`, `gcloud`, or `terraform` can't verify TLS certificates

**Cause.** By default, sandboxed commands in Claude Code on macOS can't reach `com.apple.trustd.agent`, the system TLS trust service. Go-based tools need that service to verify certificates when `network.httpProxyPort` is used with a MITM (man-in-the-middle) proxy and a custom CA (certificate authority).

**Fix with a MITM proxy.** Change the Boolean `sandbox.enableWeakerNetworkIsolation` from its default of `false`:

```json
{
  "sandbox": {
    "enabled": true,
    "enableWeakerNetworkIsolation": true
  }
}
```

Security drops as a result, because the trust service becomes a potential path for data exfiltration.

**Fix without a MITM proxy.** Leave that key off and list the failing tools in `excludedCommands`, the setting for commands that run outside the sandbox.

## `open` or `osascript` fails with error `-600`

**Cause.** These tools send Apple Events, as do tools that open URLs in a browser. The Boolean `sandbox.allowAppleEvents` defaults to `false`, which stops sandboxed commands from sending them.

**Fix for all sandboxed commands.** Turn the key on in user or managed settings:

```json
{
  "sandbox": {
    "enabled": true,
    "allowAppleEvents": true
  }
}
```

Sandboxed commands can then launch other applications unsandboxed, and the user sees no prompt. They can also send AppleScript commands to running applications such as Terminal, subject to TCC, the per-app automation-consent prompt in macOS.

**Fix for one tool.** Add a pattern such as `open *` to `excludedCommands` instead. An excluded `open` command can launch any file or app, including one that Claude wrote.